`skills/plan-zoom-product/SKILL.md` and `skills/plan-zoom-integration/SKILL.md` are the two planning skills among the primary entry skills of the Zoom Plugin, a Zoom developer plugin in anthropics/knowledge-work-plugins. The first, `plan-zoom-product`, picks the right Zoom developer product. The second, `plan-zoom-integration`, takes an idea and turns it into an implementation plan.